**Auto mode: what happens to safe and risky actions**

Auto mode in Claude Code handles each tool call according to a classifier's review. Actions that the classifier deems safe proceed automatically. Risky ones get blocked, which redirects Claude to take a different approach. If Claude insists on actions that are continually blocked, a permission prompt to the user is eventually triggered. Anthropic described this flow on March 24, 2026, when auto mode worked with Claude Sonnet 4.6 and Opus 4.6.